# Weather, prices and pilot reports in Airfield Directory compared

The Airfield Directory plugin, listed in the Claude marketplace for general aviation (GA) pilots, draws on several kinds of information about an airfield. They differ in what they answer and in where they originate.

| Kind of information | What the plugin offers | Origin or status given in the listing |
|---|---|---|
| Weather | METAR (observation) and TAF (forecast) reports, runway-specific crosswind analysis, hazard decoding | Described as live |
| Webcams | Views from airfield cameras | Described as live |
| Costs | Comparison of landing fees and fuel prices | Aerops |
| Local knowledge | Insider tips on transport, facilities and local quirks | Community pilot reports |

Weather and webcams speak to present and forecast conditions. A pilot weighing which runway the wind favours would turn to the crosswind analysis, since it is worked out per runway. Cost data answers a separate question, namely which of several airfields is cheaper to land at or to refuel at. The pilot reports cover matters that neither of those addresses, such as transport and facilities.

Among the plugin's six tools, `airfield_weather_get` and `airfield_webcam_image` carry names matching the two live categories. The remaining four are `taxonomy_list`, `airfield_search`, `airfield_list_by_h3` and `airfield_get`. The listing sums up the combination as an "AI co-pilot for flight planning" that supplies airfield reports, fees and aviation data.